Mock job interviews run for twenty or thirty exchanges in a career-practice app, and each request resends the full transcript. The developer wants earlier exchanges to be reused cheaply and is deciding how much caching logic to write.

For multi-turn conversations on the Claude API, automatic prompt caching is the right default. The manual pattern for a conversation is a breakpoint (the point up to which the prompt is cached) on the last content block of the newest turn, so that each request reuses the prior conversation as its prefix. Done by hand, the code must mark a new block on every request:

```json
messages[-1].content[-1].cache_control = {"type": "ephemeral"}
```

A top-level `cache_control` field yields the same placement with no marker bookkeeping:

```json
"cache_control": {"type": "ephemeral"}
```

Explicit markers remain necessary where a model or platform lacks automatic caching, or where one turn appends more than 20 positions.